The comparison table in Anthropic's "Skills explained" guide has a row stating what each of five Claude building blocks provides. Skills provide procedural knowledge. Prompts provide moment-to-moment instructions. Projects, which are self-contained workspaces with their own chat histories and knowledge bases, provide background knowledge. Subagents provide task delegation, and the Model Context Protocol (MCP) provides tool connectivity.